Two updates, one error: a developer at an architecture firm sends a plugin list with one extra entry and gets a `403`, then sends a list with one entry fewer and gets the identical `403`. The firm's Claude organization happens to have zero data retention.

Zero data retention is an example of a restricted compliance configuration. For such an organization, the Claude Tag API (beta, Claude Enterprise organizations only) answers a request that adds to a Claude Tag Bundle with `403` `compliance_configuration_restricted`. A replacement of repositories or plugins that only removes gets the same `403`, as does every `POST`. This restriction takes precedence over any other that describes the organization.

Shrinking or retrying the request won't help. This restriction doesn't block reads, or deletions of a credential or domain entry, and the Anthropic account team can say what the organization can change.